**Q: I changed our Claude Code managed settings so the Claude Desktop policy should apply now. I'm watching `main.log` and the collector for an all-clear and see nothing. How do I confirm the fix?**

Neither `main.log` nor your collector shows the recovery, so use a diagnostic report. First, read which session types the `main.log` warning names (Code sessions, sessions in the Claude tab, or both). Have the user start a new session of each named type, then generate a diagnostic report from Claude Desktop. Once no policy limit is missing, `managed-config.txt` in that report no longer lists the warning. These steps apply to the on-device check in Claude Desktop 5.1231.0 or later; SSH sessions and Code sessions in WSL have their own checks.